# The feedback skill of the TRES Finance plugin

The TRES Finance plugin is the official Claude Code plugin of TRES Finance (tres.finance). It covers blockchain accounting workflows, ledger management and transaction analysis, and its files are kept under `tres-finance-plugin` in the GitHub repository anthropics/claude-plugins-community. One of its skills, `tres-request-skill-update`, is concerned with the plugin itself. It walks a user through writing clear, actionable feedback about the plugin, its skills or the TRES MCP, the tool interface through which Claude calls TRES. Bug reports, feature requests, skill improvements, new skill ideas, MCP issues and workflow friction are all in scope, and so is positive feedback about what works well.

The finished feedback is stored by calling the TRES MCP tool `save_ai_conversation_feedback`. Any user who holds a TRES API token can use the skill, and it requires no additional configuration.

The skill's description lists phrases that should activate it, among them "submit feedback", "report a bug", "request a feature", "something is broken", "the MCP is returning wrong data" and "I love this skill". A general question about how a skill works is explicitly not a trigger.

Two modes of operation are defined. In explicit feedback mode, the user has asked to give feedback, so the full guided flow begins at Step 1. In the end-of-conversation mode, the user has signalled that the task is finished with words such as "thanks", "that's all" or "looks good". The skill then calls for only a quick, non-intrusive nudge, and the full flow follows only when the user opts in.